**Q: Are there rules for the variable names I list when protecting env vars in Claude Code's sandbox? Also, I left `injectHosts` on an entry after switching it to deny. Will that throw an error?**

For names, yes. In `sandbox.credentials.envVars`, each entry's `name` has to begin with a letter or an underscore, and it may contain only letters, digits, and underscores. `NPM_TOKEN` and `_KEY2` qualify, while `2FA_KEY` and `MY-TOKEN` do not.

The leftover field is harmless. Claude Code accepts mask fields such as `injectHosts`, `extract`, or `decode` on an entry whose `mode` is `"deny"`, but it ignores them. This entry simply removes the variable from the environment of sandboxed commands:

```json
{ "name": "GITHUB_TOKEN", "mode": "deny", "injectHosts": ["api.github.com"] }
```